Memory that lasts from one Claude session to the next is the need addressed by a plugin on the claude.com marketplace that carries the tagline "They guess, we remember." The listing pitches the product to AI agents generally, calling what it offers persistent and deterministic memory. That plugin appears under the full title Perseus Vault — Persistent Memory for Claude.